One budget officer, Nadia, cannot use Claude although her teammates can. Her account is active, which puzzles Greg, the owner of their organization in Claude for Government.

Greg opens the **Readiness** page under **Settings > Readiness** in the organization admin portal and finds **Assign seat tiers to members** unfinished. The check means that an active member has no seat tier, and a member without one cannot use Claude. This is a step the organization owner clears. Greg goes to the **Users** page, where a member without a seat shows **Unassigned**, finds Nadia by that label, and assigns her a seat tier. One condition applies: he can do this when a seat is free. Seat allocation itself is a separate check, **Allocate seats**, handled by the tenant administrator or by the organization that manages the billing account.